An advisor consultation in Claude Managed Agents (beta) is one request for guidance from the session's primary thread to its configured advisor model. Billing uses the rates of the advisor model. The tokens that a consultation uses are reported in two places: the usage of the advisor thread and the usage totals of the session. If the session has a session budget, the consultation counts against it at the advisor model's list price.